**Citations and Claude Managed Agents**

Claude Managed Agents does not offer citations, the Claude Platform feature that returns the exact document passages supporting each of Claude's claims. The status of citations for Managed Agents is Not available. The Messages API is where the feature is offered, at the `/v1/messages` endpoint and with all models. Availability on every model therefore describes Messages API requests and does not extend to Managed Agents.